**A gateway that starts before its database is ready**

Kenji operates a Claude apps gateway backed by Postgres. When both restart together, the database comes up a few seconds late and the gateway exits, so he wrapped the start command in a sleep.

Claude Code 2.1.274 (September 17, 2026) handled this case in the gateway itself. At boot it began trying the first Postgres connection up to three times before exiting, so a database that became reachable a few seconds late no longer failed the boot.

If his connections are slow to open, Kenji can lengthen the Postgres connect timeout with `store.connect_timeout_seconds`, a gateway config setting added in the same release. Its default is 5 seconds.

When the database really is unreachable, the gateway still stops. The release improved that boot error to point to `store.postgres_url` and the configured timeout, the two values Kenji should check.